**Preparing an Ubuntu or Debian machine to compile a GTK Zoom client**

Before compiling a GTK desktop app against the Zoom Video SDK on Ubuntu or Debian, a developer runs three apt commands:

```bash
sudo apt install build-essential cmake
sudo apt install libgtkmm-3.0-dev libsdl2-dev
sudo apt install libasound2-dev libcurl4-openssl-dev
```

The first line brings in `build-essential` and `cmake`. The second adds the development packages for GTKmm 3.0, the C++ wrapper for GTK, and for SDL2, which the app uses to render video. The last adds `libasound2-dev` and `libcurl4-openssl-dev`. This list comes from "SDK Wrappers and GUI Integration", a guide in the partner-built Zoom plugin in Anthropic's knowledge-work-plugins repository.